In the Zoom plugin's guide "Backend Automation with Server-to-Server OAuth", an access token is requested with a POST to `https://zoom.us/oauth/token`. The body is `grant_type=account_credentials&account_id=` followed by the Account ID, and an `Authorization: Basic` header carries `CLIENT_ID:CLIENT_SECRET` encoded in base64. The response supplies `access_token` and `expires_in`.

```javascript
const response = await axios.post(
  'https://zoom.us/oauth/token',
  'grant_type=account_credentials&account_id=' + ACCOUNT_ID,
  {
    headers: {
      'Authorization': 'Basic ' + Buffer.from(`${CLIENT_ID}:${CLIENT_SECRET}`).toString('base64')
    }
  }
);
```